A cap of 1,000 rows applies to the results of SQL queries run from Claude against Cafeteria's young-consumer data. The queries are written in ClickHouse SQL, are read-only, and target documented Cafeteria tables. Teams turn to them when they want a data slice that the other tools in the package don't cover. The feature belongs to the Cafeteria connector for Claude, which requires a Cafeteria account.